**GitHub Secrets for Claude Code GitHub Action credentials**

GitHub Secrets are where the credentials for the Claude Code GitHub Action belong. Never commit an API key or an OAuth token directly to the repository. Always store it as a secret, then reference the secret from the workflow file, so the file contains the reference and not the value.

```yaml
- uses: anthropics/claude-code-action@v1
  with:
    anthropic_api_key: ${{ secrets.ANTHROPIC_API_KEY }}
```